`Request rejected (429)` in Claude Code, the error for rate limiting by an API provider, gateway, or proxy, can be addressed by raising the limit or by lowering the load. For the limit, check your provider console for the active limits and request a higher tier if needed. For the load, reduce concurrency: avoid running many parallel subagents, or run `/model` and switch to a smaller model for high-volume scripted runs.